Making a Claude profile public depends on both plan and region. Team and Enterprise users can't do it, and the EU and UK have no public profiles at all. Claiming a username is a separate step that remains open in those two regions, and the choice is permanent, because a username can't be altered once picked. The plan on which users can claim a username, and elsewhere also publish their profile, is Ultra.